`anthropic.apiKey` and `anthropic.authToken` are Java system properties that `fromEnv()` treats as part of the environment in the Anthropic Java SDK v3. When `fromEnv()` searches for a Claude API credential, an empty key or token counts as unset, whether it sits in an environment variable or in one of these properties. The v2 SDK handled this differently and used the empty value as the key or token.